**Turning a document's tools into an agent**

Once a document has its vector and summary tools, the Claude Cookbook's multi-document agents notebook (March 2, 2024) needs something that chooses between them using Claude Opus 5.5. The Python code creates one agent for each document and files it in a dictionary under the document's title, so `agents["Toronto"]` holds the Toronto agent. The LlamaIndex class for this is `ReActAgent` from `llama_index.core.agent`, and the constructing call is `ReActAgent.from_tools(query_engine_tools, llm=llm, verbose=True)`.